**Session runtime with async tools**

Session runtime in Claude Managed Agents (beta) accrues while a session's status is `running`. With async tools, the agent makes tool calls from short scripts and keeps working, and `running` time includes periods when the agent does nothing but wait for a script or for a call that the server runs. A call waiting on your client differs: once nothing else runs and the session is idle, it accrues no runtime.